The Zoom Tasks API has the base URL `https://api.zoom.us/v2`, which is the prefix placed before endpoint paths such as `/tasks/items`. Its canonical machine-readable description is an OpenAPI JSON file at https://developers.zoom.us/api-hub/tasks/methods/endpoints.json. Both addresses are given in the Tasks reference of the partner-built Zoom plugin for Claude, which lives in Anthropic's knowledge-work-plugins GitHub repository.